When a Claude account lacks a link to its organization's access on Anthropic's learning site, the person sees a notice in Claude Academy saying they haven't been added to the organization yet. The fix lies with the organization's Claude admin, not with the learner in Academy, so the first step is asking that admin to add the account. Three steps follow once that is done: signing out of claude.ai, signing in again, and authorizing Claude Academy once more.